The firm reminder example in the invoice-chase skill of Anthropic's Small Business plugin explains why its email to a repeat late payer works. One reason it gives is that the email states the facts directly: the amount, the invoice number, the days overdue and the original due date. Its sample message, written to a made-up customer, does this at the start: "Invoice #1038 for USD 450 is now 47 days past due. The original due date was March 11."